Before signing a young singer, a talent scout at a small record label wants hard figures: how often the songs are played, how the singer does on social media, which playlists carry the songs, and where the listeners live. Viberate music data, a plugin in the Claude marketplace, is described as supplying these kinds of information. According to its listing, it provides real streaming numbers, social metrics, playlist placements, audience geography and chart rankings. The listing says the coverage extends to millions of artists and tracks. Audience geography speaks to the scout's question about listener location, and chart rankings add a measure he had not asked about. He can add the plugin through the "Add to Claude" link on its marketplace page.